A deal's stage feeds the forecast that a business owner reports to other people, which is the reason given for flagging and deferring `StageName` instead of editing it; `Amount` is likewise never written. Closing an Opportunity is off limits, and so is creating one unprompted. What can change, during cleanup and with the owner's approval, is `NextStep` (taken from the next step extracted) and `CloseDate` (when the evidence names a date). These Salesforce limits come from `crm-autopilot`, a skill in Anthropic's small-business plugin.